Marisol is building a file-browser view so that teachers at a tutoring company can look through their agent's saved memories. Each screen should show one folder level, yet her request returns everything nested beneath the folder, and she has been rebuilding the tree by hand.

The `depth` query parameter of List Memories, a beta Claude API endpoint on Amazon Bedrock, controls how far below `path_prefix` the listing goes. It is optional and defaults to `0`, which lists every memory under the prefix. Passing `1`, the highest allowed value, lists only the direct children and groups anything deeper into `memory_prefix` items.

```
GET /anthropic/v1/memory_stores/{memory_store_id}/memories?path_prefix=/notes/&depth=1
```

Marisol can draw `memory` items as files and `memory_prefix` items as folders.